After updating her tools, Ingrid finds that `mcpdo` commands fail with `daemon_unverified`, and asking the client to shut down its background process doesn't help.

`mcpdo` is the experimental MCP client in `@modelcontextprotocol/inspector`, and its connections live in a daemon named `mcpdod`. Before sending anything, `mcpdo` checks that the daemon proves it holds the daemon token. Because of that check, an impostor listening on the daemon's socket or pipe receives nothing. A daemon from a release that predates the check fails it with `daemon_unverified`, and `mcpdo daemon stop` can't reach that daemon either. Ingrid has such an old daemon still running, so she ends the process directly:

```bash
pkill mcpdod
```

On Windows, she would end it in Task Manager. `mcpdo` starts its daemon on demand, so she doesn't launch a replacement by hand.